**ngrok for local Zoom webhook testing**

ngrok is the tool that the Zoom plugin's testing guide (Anthropic's knowledge-work-plugins repository) recommends for exposing a local development webhook server to the internet. After installation, the local server is started, and a tunnel is opened from a second terminal:

```bash
npm install -g ngrok
node server.js  # Running on port 3000

# In another terminal, create tunnel
ngrok http 3000
```

ngrok prints a forwarding HTTPS address. That address with `/webhook` appended, for example `https://abc123.ngrok.io/webhook`, is entered as the webhook URL in Zoom Marketplace.